# Design note: a confirmation step that defaults to no

A Claude Code mod can hold a tool call until a person approves it. The JavaScript hook listens for `tool.call`, which fires before a tool runs, and awaits `$.ui.ask` from the mods API `$`. The core of the hook body, where `e` is the event and `next` passes the call on, is this:

```javascript
let answer = 'Refuse'
try {
  answer = await $.ui.ask('Run this command? ' + e.command, ['Run it', 'Refuse'])
} catch {
  // Nobody answered
}
if (answer !== 'Run it') {
  return { deny: 'The user declined this command. Ask before trying a different approach.' }
}
return next(e)
```

**Start from refusal.** `$.ui.ask` rejects in a `claude -p` run and when the user dismisses the question. Because `answer` begins as `'Refuse'`, both cases end in a denial.

**Approve on an exact match only.** A user may type instead of picking a label, and the call then resolves to the typed text. Testing against `'Run it'` refuses every other string. Testing for `'Refuse'` alone would let a typed "no" through.

**Leave permissions in place.** Approval leads to `next(e)`, after which the usual permission check still runs.

**Wait in the right place.** The hook's time limit ignores time inside `$.ui.ask` but counts time awaiting a promise of your own. A timed-out hook is skipped, so the held command would run. A `.catch` handler chained onto the registration that `on` returns can refuse it, and the `catch` block above is not that handler.

**Address the right reader.** Guidance for Claude belongs in the `deny` text. `$.ui.log` can record the decision in the transcript, but only as a dim line that Claude doesn't read.